**Outlook history gone, Word history intact**

If a user finds that Outlook conversations have disappeared while those in Word, Excel, and PowerPoint are still listed, a recent sign-out is a likely explanation. The three document apps keep their lists because history follows the identity, and the identity is the same when the user signs back in to Claude. Claude for Outlook follows a separate rule in Claude for M365: a sign-out or an account switch deletes its data, including Outlook conversations in the same storage.